A homebrewing assistant was told at turn five to use metric units. When the brewer flips a setting to gallons, the app finds that old instruction and replaces its text. Cache hits drop, and some requests fail.

Mid-conversation system messages (`role: "system"` entries in `messages` on the Messages API) work as an append-only record. Editing or deleting one that was already sent invalidates the prompt cache from that position onward. On models with preserved thinking it also invalidates all later thinking blocks, and the request can return a 400 error.

The app should keep the metric instruction and add a new one after the latest user turn:

```json
{ "role": "system", "content": "From now on, give volumes in US gallons." }
```

For a one-off conversion, the guidance is sent from the outset with `clear_at: "next_user_message"`, a turn-scoped message in beta under `mid-conversation-system-clear-at-2026-08-21`, and then left where it is.